Applications that trim or rebuild assistant messages before resending them need to stop doing so when they pin a remote MCP server's tool list in Claude's MCP connector (beta). Pinning requires every assistant message to be returned exactly as received, with its `mcp_tool_listing` blocks kept in. Sending the pinning beta on the first turn alone is also not enough, since every request must carry it in place of `mcp-client-2025-11-20`. In Python that means `betas=["mcp-client-2026-09-15"]` on each call, on the Claude API or Claude Models on Google Cloud (Anthropic managed).